`limit` and `page` are the pagination query parameters of List Plugin Installation Settings, `GET /v1/organizations/plugins/{plugin_id}/installation_settings`, in the Plugins API for Claude Enterprise organizations. `limit` sets the number of items per page; it defaults to 20 and ranges from 1 to 100. `page` takes the `next_page` token from the previous response and has a maximum length of 2048. In the response, `next_page` is either a string or null. Both parameters are optional.